**I supervise a law school clinic and my students are curious too. Do we all install the same Claude for Legal plugin?**

Supervisors and students have different plugins. As a clinic supervisor, you install `legal-clinic` and start with `/legal-clinic:cold-start-interview`. Law students install `law-student` and start with `/law-student:cold-start-interview`. In both cases the first command is the plugin's setup interview. Claude for Legal also has a plugin for legal ops staff and anyone looking for skills: `legal-builder-hub`, whose first command is `/legal-builder-hub:registry-browser`.